The Barcode Generator plugin for Claude does more than produce sheets of labels. Its marketplace listing names four other outputs: a Wi-Fi card, a sign that carries a QR code, a label for a shipping case, and a single code delivered as an SVG file. For that single code, the listing gives three barcode types, UPC, EAN and ISBN. These sit alongside the plugin's job of turning a product list into printable barcode labels.